**PDF is hosted online, and another doc is just a string. Options in the Anthropic Go SDK?**

Each has its own source type, and `anthropic.NewDocumentBlock` accepts both. For a PDF at a web address, use `URLPDFSourceParam` and fill in `URL`. For a plain-text document, use `PlainTextSourceParam` and put the text in `Data`. These sit alongside `Base64PDFSourceParam{Data: ...}`, which carries a base64-encoded PDF.

```go
msg := anthropic.NewUserMessage(
    anthropic.NewDocumentBlock(anthropic.URLPDFSourceParam{URL: "https://example.com/manual.pdf"}),
    anthropic.NewTextBlock("Summarize this document"),
)

notes := anthropic.NewDocumentBlock(anthropic.PlainTextSourceParam{Data: "Release checklist: tag, build, publish."})
```

The helper is generic, so only the source struct changes between these cases. `MediaType` and `Type` are set automatically before the block goes to the Claude API.